At a veterinary clinic chain, an agent writes one supply-reorder spreadsheet each week. The developer's script opens the file, checks it, and sends "please fix this" chat messages until the result looks right.

Claude Managed Agents has a kickoff event for this kind of job. When a session exists to produce a single checkable deliverable, such as an artifact, a report or a PR, the event to start with is `user.define_outcome` instead of `user.message`. It carries a rubric, a written list of criteria. The harness grades each iteration against that rubric and the agent revises until the work passes, which replaces the script's retry loop.

The two events are alternatives. The kickoff sends either `user.define_outcome` or `user.message`, never both. In the TypeScript SDK, either one is sent with `client.beta.sessions.events.send`.